**Which folders to delete to reset Claude Desktop on 3P**

Wiping Claude Desktop on third-party (3P) from a device destroys any conversation history that has no copy elsewhere, and that loss is unrecoverable. It can also take standard Claude Desktop's files with it when that mode runs on the same machine, since the two share a user-files folder. Among the steps of the full reset is the deletion of that folder, `~/Claude/`, together with the app's application-data directory.